**Q: We have people in a few different roles trying out the corporate-legal plugin: one partner-track associate at a big firm, one in-house lawyer, one person at a legal aid office. Will setup ask them all the same follow-up questions?**

It won't. The cold-start interview in the corporate-legal plugin (anthropics/claude-for-legal on GitHub) tailors its questions to the practice setting each person picks. A midsize or large firm user is asked about the approval chain, billing thresholds and who signs off above them. The in-house lawyer is asked about the escalation matrix, who the GC/CLO is, and when something goes to the business. Anyone choosing government, legal aid or clinic is asked about supervision structure and any restrictions on their practice.